**Keeping Claude Science code inside the sandbox on connected machines**

An Owner on a Team or Enterprise plan may want members to keep the sandbox, which restricts the files and sites code can reach, on servers and clusters connected to Claude Science by remote control. Unless blocked, members on Claude Code 2.1.347 or later can disable it or let Slurm jobs run outside it. The block goes in **Organization settings > Claude Code > Managed settings**. Any Claude Code settings deployed to devices need copying there too, because most of them get replaced. One entry covers both cases:

```
"remoteTools": { "allowWithoutSandbox": false }
```